Tomás maintains a live-chat helper for a travel agency and keeps a timing log of its calls to the Claude Messages API. He wants to compare the calls by the mode that served them, but he has only been guessing from stopwatch numbers, which network delays muddy.

The Messages API reports the mode directly. The `usage` object in the response includes `speed`, the inference speed mode used for that request. Its value is `"standard"` or `"fast"`, and the field can also be null.

A `usage` excerpt for a request served in fast mode contains this:

```json
{
  "speed": "fast"
}
```

Tomás adds `usage.speed` as a column next to his timings and groups the rows by it. Rows where the value is null go into a separate group, since a null names neither mode.